**Upgrade note: teaching an older integration the Google add-in values**

*Audience:* maintainers of a Compliance API client for a Claude Enterprise organization whose code treats every `office_agents` local session as Microsoft 365.

**What changed.** On October 5, 2026, the API started recording three Google values in `product_surface`, the field that names the product behind a local session: `office_agents/google_docs`, `office_agents/google_sheets`, and `office_agents/google_slides`. They share a prefix with the Claude for Microsoft 365 values, which are `office_agents/excel`, `office_agents/powerpoint`, `office_agents/word`, and `office_agents/outlook`.

**Changes to make**

1. Match the whole value. The prefix alone does not separate Microsoft apps from Google apps.
2. Give bare `office_agents` a neutral label such as "add-in, app not recorded." It can come from either family, and no other part of the response settles which one.
3. Overwrite stored values on each sync. `product_surface` follows the session's most recent activity. A Google add-in session last active on or before October 5, 2026 can show bare `office_agents`, and it switches to the matching Google value if the user works in it again.
4. Keep the remaining cases as they are: `cowork` for Cowork in Claude Desktop, `claude_code`, `claude_science`, `claude_in_chrome` for the extension's built-in chat, and `null` when the product was not recorded.
5. Replace any branch that rejects unknown values with one that passes them through, and ignore unexpected fields, so the next product surface needs no emergency fix.

```python
def addin_family(surface):
    if surface in ("office_agents/excel", "office_agents/powerpoint",
                   "office_agents/word", "office_agents/outlook"):
        return "Microsoft 365"
    if surface in ("office_agents/google_docs", "office_agents/google_sheets",
                   "office_agents/google_slides"):
        return "Google"
    if surface == "office_agents":
        return "add-in, app not recorded"
    return surface  # other, unrecognized, or None
```